With the token confirmed as present, current and correctly copied, a tunnel that still won't connect makes the firewall the next suspect. An MCP tunnel on Claude Platform, a research preview feature, depends on an outbound connection from cloudflared to the tunnel edge, and blocked egress is a common reason for failure. The traffic to check in the firewall rules is outbound TCP/UDP on port 7844.